**The `anthropic_telemetry_destination` data source**

Anthropic's Terraform provider, published as `anthropics/anthropic` and in public beta, includes a data source named `anthropic_telemetry_destination` that reads an OpenTelemetry destination. A destination combines four things: an OTLP/HTTP endpoint, the request headers that accompany every delivery to that endpoint, a setting for what the exported spans contain, and the set of workspaces that it covers.

Ownership sits at the organization level: a destination belongs to an organization. Routing follows from coverage. The spans of a workspace are sent to every destination that is both enabled and covers that workspace, so a workspace covered by two enabled destinations has its spans delivered to both.

The data source takes a single required argument, `destination_id`, a string with the destination's ID in the form `tdst_...`. Everything else in its schema is read-only. There are ten such attributes: `created_at`, `delivery_health`, `display_name`, `endpoint_url`, `header_names`, `id`, `state`, `traces`, `updated_at` and `workspaces`. The `display_name` is a human-readable name and is null when none was set. The `traces` attribute holds the destination's settings for the traces it receives, and `workspaces` says which of the organization's workspaces the destination covers.

One attribute needs care in interpretation. `endpoint_url` is the base URL of the OTLP/HTTP endpoint, returned exactly as it was registered, and it is not necessarily the address to which spans are posted. On delivery, the API appends a per-signal path such as `/v1/traces` to the base URL, unless `traces.endpoint_url` is set.